Inês, who manages stock for a bicycle shop, has added the Supersql plugin to Claude and used it to explain a few queries. Now she wants Claude to look at the shop's own Postgres database, and she wonders whether she is supposed to type in the database password to make that happen.

She is not. The plugin's listing in the Claude marketplace says of Supersql, "It never asks for a password." What she is missing is the Supersql app. The listing states the condition directly: "Your own databases need the Supersql app on your Mac: Claude cannot reach them without it." The plugin without the app still lets her check, fix, convert and explain SQL, and ask questions of CSV, Excel, Parquet or SQLite files. For the shop's database, her next step is to get the Supersql app onto her Mac.